`handleEvent` is the event router in the Zoom plugin's webhook server example, found in Anthropic's knowledge-work-plugins repository. It runs a switch statement on the Zoom event name and has cases for five events: `meeting.created`, `meeting.started`, `meeting.ended`, `meeting.participant_joined` and `recording.completed`. Any other event reaches the default branch and is logged as unhandled:

```javascript
default:
  console.log(`Unhandled event: ${event}`);
```